Dispatch at a food-delivery startup is written in Go, and menu management in Java. Both services give Claude (claude-opus-5-6) tools, and in both a failed call sends Claude raw error text. One engineer proposes a checkpoint in the loop that rewords failures first.

The SDK tool runner, in beta, does not currently support intercepting tool errors in either language. Go's runner converts an error returned by the handler into a tool result with `is_error: true`, and Java's does the same with any exception thrown by the tool's function.

The rewording therefore belongs inside the tool. In Java, catch the exception within the function and return your own content. In Go, return a result instead of the error (`findCourier` is the app's own function):

```go
courier, err := findCourier(ctx, input.Query)
if err != nil {
	return anthropic.BetaToolResultBlockParamContentUnion{
		OfText: &anthropic.BetaTextBlockParam{
			Text: "Courier lookup failed. Try again shortly.",
		},
	}, nil
}
```